A developer runs a nightly agent on Claude Fable 5 that repairs broken builds for a mobile banking app. Every few nights it rediscovers the same quirk in the test setup and spends an hour working around it. She is sketching a database and retrieval layer to carry knowledge from one run to the next.

What fits here is a memory system: a place where the model writes notes and reads them back on later runs. Claude Fable 5 performs particularly well when it can record lessons from previous runs and reference them. The storage does not need to be elaborate, and a Markdown file is enough. She can skip the database, give the agent somewhere to write notes, and tell it in the prompt to save what it learns there and consult those notes in future runs.